# Worked Example: Mapping a New Office to Zoom Phone Endpoints

A developer is planning a script for a company that is opening a branch office. She looks up each task in the Zoom Phone endpoint inventory, `skills/rest-api/references/phone.md`, part of the partner-built Zoom plugin in anthropics/knowledge-work-plugins. Her plan pairs each method and path with its operation ID.

```
GET    /phone/sites                                                  listPhoneSites
POST   /phone/sites                                                  createPhoneSite
GET    /phone/sites/{siteId}                                         getASite
POST   /phone/users/batch                                            batchAddUsers
GET    /phone/users                                                  listPhoneUsers
POST   /phone/users/{userId}/calling_plans                           assignCallingPlan
POST   /phone/users/{userId}/outbound_caller_id/customized_numbers   addUserOutboundCallerNumbers
```

The first three lines list the existing phone sites, create the new one and read its details. The next two batch add the staff and list phone users. The last two assign a calling plan to a user and add numbers for that user's customized outbound caller ID.

She then notes the corrective calls. A mistake in the site is fixed with `PATCH /phone/sites/{siteId}` (`updateSiteDetails`), and `DELETE` on that path (`deletePhoneSite`) removes the site. Properties of several users change together through `PUT /phone/users/batch` (`updateUsersPropertiesInBatch`).

For calling plans, `PUT /phone/users/{userId}/calling_plans` (`updateCallingPlan`) updates the plan, while unassigning it takes a plan type in the path: `DELETE /phone/users/{userId}/calling_plans/{planType}` (`unassignCallingPlan`). A user's caller ID numbers are reviewed with `GET` (`listUserCustomizeOutboundCallerNumbers`) and removed with `DELETE` (`deleteUserOutboundCallerNumbers`), both on the `customized_numbers` path shown above.

Her final step follows the inventory's own note, which is to confirm each operation's scopes on its Zoom API Hub page before implementation.